**Q: Claude for Financial Advisors, CAIS read: CAISey lists households and none matches, or two do. Then what?**

Claude asks nothing more. The CAISey rules in Anthropic's Claude for Financial Advisors plugin tell it to return the status `IDENTITY MISMATCH` with every household that CAISey, CAIS's assistant, listed. The same status applies if CAISey asks again after Claude has already replied with a name, because a read replies once in a thread and never twice; Claude returns it with what CAISey listed. The rules also have Claude name in `notes` each other household CAISey listed, written as CAISey wrote it:

```
CAISey also listed: Isabel R. Vasquez.
```